Titles in a retail chain's session catalog come from the first thing said in each Cowork conversation, yet some long-running sessions end up untitled. Their first record has no content at all.

The catalog reads the Compliance API's local session messages endpoint, which returns transcripts of sessions run on users' machines for Claude Enterprise organizations. Those transcripts honor the retention period. Once a session's earliest calls have aged past it, a single placeholder takes their place at the start, with an empty `content` array and this `provenance`:

```json
{
  "type": "content_unavailable",
  "reason": "retention_elapsed"
}
```

The messages that are still retained follow it. The title generator should skip this placeholder, take its text from a later message, and note that the opening of the conversation has expired. If every call had aged out, the endpoint would have returned 404 Not Found with no transcript.